**`plugin_marketplaces()`: retrieve, update and list (Anthropic Rust SDK, beta)**

`client.beta().organization().plugin_marketplaces()` gives Rust code access to an organization's plugin marketplaces through the beta namespace of the Anthropic Rust SDK. `retrieve(PluginMarketplaceRetrieveParams)` calls `GET /v1/organizations/plugin_marketplaces/{marketplace_id}`, and `update(PluginMarketplaceUpdateParams)` calls `POST` on that same path. Both return a `BetaPluginMarketplace`. `list(PluginMarketplaceListParams)` calls `GET /v1/organizations/plugin_marketplaces` and returns `Page<BetaPluginMarketplace>`.

```rust
// params: PluginMarketplaceRetrieveParams; returns BetaPluginMarketplace
client.beta().organization().plugin_marketplaces().retrieve(params).await
```